Evaluator-optimizer workflows, which loop a generator agent with an evaluator agent, work under two conditions according to Anthropic's "Common workflow patterns for AI agents—and when to use them" (March 5, 2026). First, there must be clear, measurable quality criteria that an AI evaluator can apply consistently. Second, the gap between first-attempt quality and final quality must be meaningful enough to justify the extra tokens and latency.